`DELETE /sessions/{session_id}`, sent to the gateway, is the way to end a session in the Kubernetes tier of the Claude Agent SDK hosting cookbook, because it cleans up the session's mapping in Redis. Like every other session operation, it is owner-only. For a session named `demo` created by the demo tenant `alice`, whose token is in `ALICE_TOKEN`:

```bash
curl -X DELETE http://localhost:8080/sessions/demo \
  -H "Authorization: Bearer $ALICE_TOKEN"
```

Running `kubectl delete pod` works too, but it leaves a stale session-to-pod-IP entry in Redis until the next request on that session returns 502.